# Worked Example: Case Studies, Motion and Traffic with the Webflow Plugin for Claude

Suppose a design studio runs its website on Webflow and wants to refresh how it presents its case studies. The studio's marketer uses the Webflow plugin for Claude for three jobs in turn.

**Job one: the content.** Case studies are repeating content, and Webflow keeps such content in CMS collections, the databases behind things like blog posts and case studies. The plugin can set up these collections, restructure them, and then write and update their items in bulk. The marketer asks Claude to restructure the case study collection and update the items together.

**Job two: the motion.** The marketer wants one page to feel more interactive and first points the agent at a page branch, which is a private copy of that page. According to the Webflow listing on the Claude marketplace, working on a branch leaves the live site untouched while the work is under way. Claude adds motion and interactivity to the page. The marketer then fine-tunes the result personally on a visual timeline.

**Job three: the numbers.** Later the marketer asks, "Which are our top pages, and how has engagement changed over time?" The plugin supports questions about traffic, top pages and engagement over time, and the answer arrives in the conversation.